Local stdio, in the `build-mcp-server` skill of the mcp-server-dev plugin, means a Model Context Protocol server run as a script launched via `npx` or `uvx` on the user's machine. The skill considers it fine for personal tools and prototypes but marks it "not recommended for distribution". It gives three reasons: users need the right runtime, the developer can't push updates, and the only distribution channel is Claude Code plugins. Claude is told to recommend it only as a stepping stone. If the user insists, Claude scaffolds it but notes the upgrade path to MCPB, a local server bundled with its runtime.